Copying a teammate's TypeScript approach, a data analyst added an extra key of sales figures to the dictionary that her Python tool returns, and the figures never reached Claude. The key was `structuredContent`, the optional JSON object that a TypeScript handler can set on a tool result. In the Python Claude Agent SDK, the `@tool` decorator forwards only `content` and `is_error` from the handler's return dict, so that key is not passed on. To send JSON to Claude from a Python `@tool` handler, she returns a text block that contains the JSON:

```python
import json
from typing import Any
from claude_agent_sdk import tool


@tool("get_sales", "Get sales totals for a region", {"region": str})
async def get_sales(args: dict[str, Any]) -> dict[str, Any]:
    data = {"region": args["region"], "total": 48200}
    return {"content": [{"type": "text", "text": json.dumps(data, indent=2)}]}
```

The sales figures now travel inside `content`, which the decorator does forward.